While reviewing infrastructure code at a knitting-pattern generator, an engineer reads a request from the founder: keep Anthropic's investigation requests and the team's answers for more than seven years, as a company archive.

Enterprise Frontier Safeguards (beta) has a setting for this on Amazon S3. Safety Cases, Safety Notices and response files in the Case bucket expire after 2,555 days by default. A longer period is set when deploying the setup file, under a name that depends on the tool:

| Tool | Setting |
| --- | --- |
| CloudFormation | `ReviewExpiryDays` |
| Terraform | `review_expiry_days` |

The number has a second effect. After one of these files expires, is replaced or is deleted, it remains as a noncurrent version for up to that many days.

The setup file asks that the bucket's configuration stay unedited after deployment, with setting `ReviewExpiryDays` as the one exception. Transcripts still expire after up to 30 days.